BOLA and BFLA are two of the OWASP API Security risks, and a plugin in the Claude marketplace states that its vulnerability detection is aligned with that set of risks, these two included. The same listing says that detection comes alongside automatic auditing of OpenAPI specs and the application of AI-powered fixes. These capabilities are claimed for 42Crunch API Security Testing, which runs in Claude Code.